**I like the idea of Claude Skills, but I do dozens of different things with Claude every week and can't tell which one deserves a skill. How do I pick?**

Choose a task that you have already explained to Claude more than once. A skill packages your approach so that Claude applies it automatically, so repetition is what makes it worth building.

There is a simple cue to watch for. When you notice yourself naming the same format, the same tone and the same example of a good result for the same task a second time, package those three things into a skill. A weekly team update fits well. For something you need done only once, a well-written regular prompt works fine.